**Q: My agent needs different tool behavior at different steps. Cache-wise, is it cheaper to vary the `tool_choice` parameter or to edit the tool list each time?**

A: Varying `tool_choice` does far less damage. In Claude prompt caching, a change to `tool_choice` affects only message blocks: the messages cache is invalidated, but the cached tool definitions and the cached system prompt remain valid. Editing the definitions in the `tools` array, whether names, descriptions or parameters, invalidates all three levels (tools, system and messages). Neither option is free, since both lose the cached conversation messages. With a large tool set and a long system prompt, though, keeping the definitions fixed and changing only `tool_choice` preserves those two cached sections.